**A customer wrote to our support team asking where they can see what our app has cost them and how to disconnect it. We use Claude's Linked billing. What do I tell them?**

Send them to the [Linked platforms](https://platform.claude.com/keys/linked-platforms) page in their own Claude Console. Linked billing (in beta on the Claude API) charges your app's Claude usage to the customer's Claude organization, and the customer manages that connection on Anthropic's pages, not in your product. On Linked platforms, a member with the Admin or Billing role can see what your app has cost this month and can set a spend cap, which is a monthly limit on what your app can bill them. To disconnect, they click your app, click **Unlink**, and confirm in the dialog box.